**Briefing: Badger Maps (Standard) in the Claude marketplace**

Badger Maps (Standard) has a listing in the Claude marketplace on claude.com, where an "Add to Claude" option is offered. The listing's tagline calls Badger Maps "the #1 field sales platform." That ranking is the listing's own description of the product. Field sales here means reps who travel to visit customers and prospects in person.

Most of the listing is about Badger AI, which it presents as a new layer of intelligence on top of the Badger Maps platform that a sales team already uses. Adoption is feature by feature: a team opts into whichever capabilities make sense for its workflow, and the range runs from AI-built routes to automated updates of the CRM (the customer relationship management system). The stated aim is for Badger to take over busy work so that reps have more time for selling.

Badger Maps names three burdens of traditional field sales and claims that Badger AI eliminates all of them:

1. Reps planning their routes by hand.
2. Hours of admin after a long day in the field.
3. Follow-ups that fall through the cracks.

Beneath the product description, the listing gives the tools that come with Badger Maps (Standard) for Claude. There are 21 of them, and by name they fall into five areas: accounts, check-ins, routes, follow-ups and users.